# Decision guide: who to involve in Structure & Identity, Access and Governance

A Claude Enterprise rollout has five decisions: Structure & Identity, Access, Governance, Spend (caps and escalation) and Visibility (measurement and retention). This guide covers the first three. In each, the person holding the Owner role in Claude Enterprise takes part and brings specific material to the others.

**If you are deciding organizations and groups, it is Structure & Identity.** Involve the people who run your identity provider (IdP), for example Okta, Microsoft Entra ID or Google Workspace. Add those who know what your directory can express, such as IT operations. Bring them your proposed group structure along with the directory groups it depends on.

**If you are deciding surfaces and connectors, it is Access.** Two sets of people join the Owner. One is the leads or champions of the teams using Claude, who can describe daily work and tooling. The other is whoever answers for data risk and can sign off on connector access. Bring three things:

- which groups receive which surfaces and connectors
- the phase order
- the workflow behind each write grant, meaning each connector grant that writes

**If you are deciding customization, it is Governance.** Involve those who own change management and enablement, such as an AI Center of Excellence. Your security lead joins on one condition: the posture is not yours alone to set. Bring the governance posture options and explain what each one asks of members.

| Decision | Scope | Material to bring |
|---|---|---|
| Structure & Identity | Organizations, groups | Group structure, directory groups |
| Access | Surfaces, connectors | Group assignments, phase order, write workflows |
| Governance | Customization | Posture options, demands on members |